**Getting a consistent issues list across a corporate team**

An issues list reads the same no matter who picks up a folder when everyone runs the data room under one set of standards. In Claude Cowork, capture those standards by explaining your rules to Claude during a diligence task, including the summary format and the provisions flagged on each deal. Next, ask Claude to turn the work so far into a skill, look it over, and save it yourself if Claude has not. The shareable result is a custom skill, for example one named `/data-room-review`.